Most runs of a dependency-upgrade agent at a software agency are cheap, but now and then one loops on a stubborn build error and costs more than the rest of the week combined. An engineer has been watching a dashboard and stopping those runs by hand.

For agent loops with a few very costly runs, Claude Platform provides two controls to set together: a Claude Managed Agents session budget and a workspace spend limit.

The session budget is a tradeoff lever, meaning it exchanges cost for intelligence. Its amount is given in cents, so "500" is $5, not $500. The workspace spend limit is the backstop for every cost lever on the platform, both those that save money without touching quality and those that trade quality for cost.